An IT administrator at a design consultancy wants to charge Claude API spending back to each team's workspace, but the column meant to show the owner is blank in every row of her export. The export comes from Get Cost Report (`GET /v1/organizations/cost_report`), a legacy endpoint whose cost items include `workspace_id`, an ID such as `"wrkspc_01AbCdEfGhJkLmNpQrStUvWx"`. The field is `null` in two cases: when the request doesn't group by workspace, and when the cost belongs to the default workspace. She adds the grouping:

```bash
curl -G https://api.anthropic.com/v1/organizations/cost_report \
    -H 'anthropic-version: 2026-10-21' \
    -H "Authorization: Bearer $ANTHROPIC_API_KEY" \
    -d 'starting_at=2024-10-30T23:58:27.427722Z' \
    -d 'group_by[]=workspace_id'
```

Any `null` that remains marks a default workspace cost. New integrations should use `GET /v1/organizations/analytics/cost` in the Usage and Cost Analytics API.